`mcp_server_name` ties an `mcp_toolset` entry to a server declared on the same agent in Claude Managed Agents (beta). Its value matches the server's `name` in `mcp_servers`. For GitHub, the server is declared with type `url`, the name `github` and the address `https://api.githubcopilot.com/mcp/`, so the toolset refers to `github`. These are the two fields passed to `client.beta.agents.create` in TypeScript:

```ts
mcp_servers: [
  { type: 'url', name: 'github', url: 'https://api.githubcopilot.com/mcp/' },
],
tools: [
  { type: 'mcp_toolset', mcp_server_name: 'github' },
],
```